**I use Claude for my job during the day and for personal projects at night. How do I keep those apart?**

Use a separate Claude account for each: one for work and one for home. Claude Cowork sessions and files live with your Claude account and go wherever that account goes, on any device. Switching computers therefore won't separate cloud sessions, because the same sessions and files are available on desktop, web, and mobile.

Shared logins aren't supported, so sharing one login is not a workaround for this.